**Recipe: building a second batch from the requests that expired (Claude Go SDK)**

After a job on the Claude Message Batches API ends, some of its asynchronously processed requests may lack an answer. This recipe collects the ones that can be sent again unchanged.

*Ingredient.* A map named `byID` from each request's `CustomID` to the original request, filled in at submission time. The map is necessary because results come back in no fixed order, so `result.CustomID` is the only reliable link to the input.

```go
// byID is a map[string]anthropic.MessageBatchNewParamsRequest
var retry []anthropic.MessageBatchNewParamsRequest

stream := client.Messages.Batches.ResultsStreaming(ctx, batch.ID, anthropic.MessageBatchResultsParams{})
defer stream.Close()
for stream.Next() {
    result := stream.Current()
    switch r := result.Result.AsAny().(type) {
    case anthropic.MessageBatchSucceededResult:
        fmt.Printf("[%s] done\n", result.CustomID)
    case anthropic.MessageBatchExpiredResult:
        retry = append(retry, byID[result.CustomID])
    case anthropic.MessageBatchErroredResult:
        fmt.Printf("[%s] %s: %s\n", result.CustomID, r.Error.Error.Type, r.Error.Error.Message)
    case anthropic.MessageBatchCanceledResult:
        fmt.Printf("[%s] canceled\n", result.CustomID)
    }
}
if err := stream.Err(); err != nil {
    log.Fatal(err)
}
```

*Why it is written this way.* The type switch has four cases because a request finishes as succeeded, errored, canceled or expired. Expired requests go straight into `retry`, since resubmitting is the remedy for them. Errored requests are printed for inspection: when `r.Error.Error.Type` is `"invalid_request_error"`, the request itself must be corrected before it is sent again, and `r.Error.Error.Message` holds the error's message.

`ResultsStreaming` yields a single stream value, so the error check happens through `stream.Err()` once `stream.Next()` returns false. The `retry` slice can then serve as `Requests` in a new `client.Messages.Batches.New` call.